**Q: Claude was setting up a connector for my shop and made a point of telling me there were no Zaps involved. Is it actually supposed to spell that out?**

Yes. The build-connector skill in Anthropic's small-business plugin tells Claude to say out loud which of two Zapier modes a build uses: on-demand actions that Claude calls only when a skill runs, or a Zap, a standing automation that runs on Zapier's side without Claude. The reasoning is that owners who hear "Zapier" picture Zaps. For an on-demand build, the skill suggests the wording "no Zaps, nothing runs in the background, Zapier is just the pipe", because otherwise the owner will wonder what invisible machinery got installed.